**Deployment decisions behind Claude Opus 5.6**

An engineering lead writing an internal review of a new computer-use agent might want to cite what Anthropic decided about deploying the underlying model and how that model was tested for safety. For Claude Opus 5.6, both the deployment decisions and the safety evaluations appear in one document, called the system card. The lead can read it at https://www.anthropic.com/document/claude-opus-5-6-sonnet-5-6-system-card and reference it in the review of the `claude-opus-5-6` agent.